# Listing the Events of a Thread in a Claude Managed Agents Session

The Claude API has a beta endpoint for Managed Agents called List Session Thread Events. It returns the events that belong to a single thread inside a session, and it is a read operation made with the `GET` method:

```
GET /v1/sessions/{session_id}/threads/{thread_id}/events
```

The path reads from the outside in. It names the session first, then the thread within that session, and finally the `events` collection. Both placeholders are path parameters of type string: `session_id` identifies the session, and `thread_id` identifies the thread whose events you want. Because both values are part of the URL, a caller needs both in hand before building the request.

The events come back in a response field named `data`, an array of `BetaManagedAgentsSessionEvent` objects. The array covers the requested thread, and its entries are ordered by their `processed_at` value.

One entry from Anthropic's example response shows what such an object can look like:

```json
{
  "id": "sevt_011CZkZGPp1iBcp4kaQSihUm",
  "content": [
    {
      "text": "Where is my order #1234?",
      "type": "text"
    }
  ],
  "type": "user.message",
  "processed_at": "2026-03-15T10:00:00Z"
}
```

Four top-level fields appear here. The `id` identifies the event. The outer `type` says what kind of event it is: this one is `user.message`, and the reply that follows it in the same example is `agent.message`. The `content` array holds blocks, each with its own `type` (here `text`) and a `text` value. The `processed_at` timestamp is the field that determines where the event sits in `data`.